# Troubleshooting: Claude Code background agents ignore an exported proxy or CA path

**Symptom.** An interactive `claude` session connects normally from a terminal where you ran these exports, but sessions started with `claude agents`, `--bg`, or `/background` sometimes fail with connection or certificate errors.

```bash
export HTTPS_PROXY=http://proxy.example.com:8080
export NODE_EXTRA_CA_CERTS=/etc/ssl/certs/corp-ca.pem
```

**Cause.** A background agent isn't a process inside the terminal that dispatched it. Claude Code hosts all `claude agents`, `--bg`, and `/background` sessions in a supervisor, a per-user process that starts on demand and keeps running after your shell closes.

All of your terminals share that one supervisor, and its environment comes from the shell that started it first. If that was the shell with your exports, background agents receive the proxy, Certificate Authority (CA) path, and mutual TLS (mTLS) variables. If another shell cold-started it, they don't, and nothing warns you. This is why the problem looks intermittent.

**Fix.** Move the variables into the `env` block of `~/.claude/settings.json`, or into managed settings:

```json
{
  "env": {
    "HTTPS_PROXY": "http://proxy.example.com:8080",
    "NODE_EXTRA_CA_CERTS": "/etc/ssl/certs/corp-ca.pem"
  }
}
```

Client certificate variables such as `CLAUDE_CODE_CLIENT_CERT` and `CLAUDE_CODE_CLIENT_KEY` can go in the same block. No other form of configuration reaches every background session on every machine.

**Check the files.** Launch `claude --debug` and read its log. A loaded CA file is reported as `CA certs: Appended extra certificates from NODE_EXTRA_CA_CERTS (/etc/ssl/certs/corp-ca.pem)`, and a client pair as `mTLS: Loaded client certificate from CLAUDE_CODE_CLIENT_CERT` and `mTLS: Loaded client key from CLAUDE_CODE_CLIENT_KEY`. A line containing `Failed to read` or `Failed to load` gives the reason a file was unusable.